**Add-a-route sequence and Argo CD automated sync**

The add-a-route sequence for a Claude Enterprise MCP tunnel has four steps:

1. Check the proxy's server certificate.
2. Map the route name to the server.
3. Check the proxy settings.
4. Apply the change to the running tunnel stack.

The sequence is repeated on every cluster or host where the tunnel stack runs. For deployments managed with Argo CD, automated sync is turned off while the steps are carried out.